A compaction block holds the summary of earlier context that the Claude API's compaction pattern produces. The summarizing is done server-side. Compaction is intended for conversations likely to reach or exceed the context window limit, and it operates within a session. One warning applies to every agent that uses it: the way the application handles `response.content` is critical and has to be correct.